Projects that land in Claude private to their owner, and design systems that stay put until an owner turns on Design systems and clicks "Move everything," are the rules for leaving standalone Claude Design under the HIPAA-ready configuration. In these organizations, no project moves before an owner has turned on both Artifacts and Design. Protected health information (PHI) has to stay out of all this work, because the organization's business associate agreement (BAA) covers neither the standalone Claude Design site nor the projects and design systems moved from it.